`BlobResourceContents` holds the binary contents of a resource in the Model Context Protocol (MCP) schema version 2026-07-28. It has two required fields: `uri`, the URI of the resource, and `blob`, a base64-encoded string representing the item's binary data. The `mimeType` field is optional and gives the resource's MIME type if known; `_meta` is optional too.

```ts
interface BlobResourceContents {
  uri: string;
  mimeType?: string;
  _meta?: MetaObject;
  blob: string;
}
```